`docker compose down`, with no `-v`, stops the old stack when self-hosted Claude Managed Agents moves to a new release on Docker Compose. Adding `-v` deletes your database. Run it in the old Compose directory, behind a check that the new `.env` exists:

```bash
ls "<new-directory>/.env" && docker compose down
```

A second command builds the new stack, starts it, and waits until the server is healthy:

```bash
cd "<new-directory>" && docker compose up --build -d
```

In both, `<new-directory>` stands for the full path of the `compose` directory in the new archive.